**Backfilling a project's early history**

*Our team used a project in the new projects experience before the Compliance API covered those projects for us. The organization-wide listing starts later than that. How do I get the earlier sessions?*

Query `GET /v1/compliance/apps/sessions/remote` with `project_ids[]` set to that project's ID. The unfiltered list omits sessions that began before the Compliance API covered these projects for your Claude Enterprise organization, and the filter is how you list them.

One gap can remain. Sessions that started before November 13, 2026 may be absent whether or not you filter by project. The filtered request must also cover exactly one organization, so a multi-organization key passes the project's `organization_uuid` as the only `organization_ids[]` value.